**Assigning people to a Zoom task through the API**

An app that assigns people to a task in Zoom Tasks, reads who is assigned, or takes someone off needs a separate OAuth scope for each action. The Zoom plugin's granular scopes reference, in the anthropics/knowledge-work-plugins repository, lists them this way:

```
Add     tasks:write:assignees    tasks:write:assignees:admin
Get     tasks:read:assignees     tasks:read:assignees:admin
Remove  tasks:delete:assignees   tasks:delete:assignees:admin
```

All three keep the plural `assignees`, including the one for removing a single assignee.